A contractor patching the Anthropic C# SDK keeps one running buffer for a whole streamed reply. Text from separate pieces ends up mixed together, and some usage counts he had at the beginning are blank by the end.

Two streaming rules in the CLAUDE.md contributor guide of anthropics/anthropic-sdk-csharp cover his bugs. First, per-block state is keyed and flushed by the event's `Index`, not by "everything accumulated so far". He should hold separate state for each index and flush only the state that belongs to the event being handled.

Second, the cumulative usage fields on the `message_delta` event are nullable. When one of them is null, it shouldn't overwrite the value that came with `message_start`, so his code should keep the earlier value in that case.